**Q: "Removed" MCP feature: does the documentation vanish too? Can I still use it?**

The documentation survives. SEP-2596 (created 2026-04-17) defines Removed as a Model Context Protocol feature that has been deleted from `draft` and will be missing from the next Current revision of the specification. You can still read about it in the Final revision in which it last appeared; a revision is Final once a later one supersedes it.

Whether you can use it depends on the revision you target. An implementation that targets that next Current revision MUST NOT depend on the feature. SDK releases that continue to support an earlier revision are not obliged to drop it.

For authoritative requirements, check the current MCP specification and changelog, since SEP-2596 is a Final historical record.